**When a Claude artifact has no "Share" button**

If you open an artifact from a Claude chat and see "Publish" or "Share & copy link" where you expected "Share," you're looking at a legacy artifact, and those labels are the ones to use for sharing it. A second type also departs from the standard sharing rules. An artifact made in Claude Cowork before August 19, 2026 is called a live artifact, and separate sharing rules apply to it.